# Anatomy of a call chain in the Anthropic Rust SDK

A request in the Anthropic Rust SDK (beta) reads left to right: a method that picks the kind of call, an optional modifier, and then `.await`. Knowing what belongs in each position makes the code easy to read and write.

**The method.** `client.messages().create(params)` resolves to the finished message. `client.messages().create_stream(params)` instead returns events, pieces of the response delivered as they arrive. The second is required for replies with a large `max_tokens` value, since the SDK answers an unstreamed request of that kind with an error.

**The modifier for streams.** `accumulate()` sits between `create_stream(params)` and `.await`. With it, the stream builds the message in addition to returning events. A program that wants nothing but the long finished reply, say one requested with `.max_tokens(64_000)`, doesn't have to read events at all:

```rust
let stream = client.messages().create_stream(params).accumulate().await?;
let message = stream.final_message().await?;
```

**The modifier for retries.** `max_retries()` placed before `.await` configures that one request:

```rust
let message = client.messages().create(params).max_retries(5).await?;
```

A method of the same name exists on the client builder, where it has a wider reach. There it sets the default for all requests, and a value of `0` turns retries off:

```rust
let client = ClientBuilder::from_env().max_retries(0).build()?;
```

With neither setting, the SDK retries eligible errors up to two times.

**Stopping early.** Cancellation isn't part of the chain. Code that no longer needs a stream, or any other request still in progress, cancels it by dropping it.